ToolUniverse's integration for Claude, installed as a desktop extension in the Claude Desktop App, includes literature and knowledge bases. They include PubMed (biomedical literature), Semantic Scholar (AI-powered literature analysis), Europe PMC (open access biomedical literature), OpenAlex (a comprehensive scholarly works database), Crossref (DOI registration and metadata), and OpenTargets (insights for systematic drug target selection). These belong to third parties, and ToolUniverse bears no responsibility for their accuracy, completeness, or continued availability.